The Google Drive connector for Claude gives Claude access to a person's Google Drive. With it, Claude can search the Drive, read the files that a search turns up, and make changes there, such as creating, sharing, moving, or trashing a file. Google restricts what the connector is allowed to change. As a result, Claude may be unable to rename, share, move, or trash a file that it didn't create, and the person should make those changes in Google Drive itself.